A logistics company's new security lead has been asked to brief the board on what could go wrong with the AI agents that the operations team wants to deploy. She needs a short list of the main dangers and a way to think about them. Anthropic's guide "Zero Trust for AI Agents" supplies one in its chapter on current threats to agentic systems. It lists the current threats identified by OWASP as including prompt injection, tool and resource hijacking, identity and access privilege abuses, memory and context poisoning, and supply chain risks. The guide also warns against treating the list as a set of fires to put out one at a time. In its words, "Chasing individual threats keeps you reactive," and it argues that Zero Trust principles provide a more durable foundation.